**Q: I'm working through Claude Academy's AI-native SDLC playbook. Is there a point where Claude runs without someone kicking it off?**

Yes, in Stage 6: Maintain. Every earlier stage needs a person to start it, while Stage 6 has Claude running headless and autonomously to close the loop. A continuously running monitoring agent could, for example, react to a new bug ticket by creating an intent.md and then carry the work through requirements, plan, build, test and review.

Headless does not mean unchecked. An independent confidence gate sits between stages. It is either a deterministic check or an adversarial reviewing agent, and it decides whether the previous stage's output continues or is escalated to a human.